**Pre-launch checklist: a long-running coding agent on Claude Opus 5.6**

Work through these items before releasing an agent that calls the Claude API directly with Claude Opus 5.6.

1. **Compare command length with cache lifetime.** The prompt cache defaults to 5 minutes, and Claude Opus 5.6 can be more likely to run long commands or tests, during which the cache can expire. If commands outlast 5 minutes, use the 1-hour duration; Anthropic's testing showed about 20–25 percent lower cost on tasks with long commands. Its writes are pricier, so choose by workload.

2. **Check the reminder trigger.** The slow-command reminder is a system message that begins "One of your commands was slow. From now on, make slow commands finish sooner." It goes out when a command takes longer than 15 seconds, no more than once per minute, and each copy remains in the conversation history. The application's own timing test, in Python:

```python
def should_remind(command_seconds, seconds_since_last_reminder):
    return command_seconds > 15 and seconds_since_last_reminder >= 60
```

3. **Audit compaction limits.** Compaction (beta) summarizes a long conversation. If it triggers at a token threshold, confirm that every request enabling it sets `max_tokens` to at least 16,000. A lower value can truncate or lose the summary, and no error reports it.

4. **Raise the limit for high effort.** Where `output_config.effort` is `xhigh` or `max`, compaction needs `max_tokens` of 64,000 or more, with the response streamed.

5. **List the approvals that can't be waived.** Anthropic's prompt for reducing check-ins says, "If the user knows and still says to go ahead, do it, unless a rule requires the approval or the stakes are very high." With that text in place, an action that needs approval regardless of the user's go-ahead has to be stated as a rule in the system prompt.

6. **Back those rules with code.** Prompts don't guarantee behavior, so the application also enforces any rule that must always hold.